**Avoiding double-counted tokens when summing Claude traces**

Adding up every usage attribute on Anthropic Python SDK OpenTelemetry spans overcounts tokens. Cache reads and cache writes have their own attributes (`gen_ai.usage.cache_read.input_tokens`, `gen_ai.usage.cache_write.input_tokens`, and the `ephemeral_5m_input_tokens` and `ephemeral_1h_input_tokens` pair under `anthropic.usage.cache_creation`), and thinking tokens have `gen_ai.usage.reasoning.output_tokens`, but all of them are counted in a larger total already. For input, that total is `gen_ai.usage.input_tokens`, which sums the `Message` object's `usage.input_tokens`, `cache_read_input_tokens`, and `cache_creation_input_tokens`. For output, it is `gen_ai.usage.output_tokens`. Tracing is in beta, so attribute names may change between versions.